**Fetching data when a widget's CSP blocks the network**

Network requests to arbitrary origins are not available to a widget in an MCP app, the kind of MCP server that also serves interactive UI into a chat iframe. The restriction comes from the iframe's CSP (content security policy). The way around it, as the `build-mcp-app` skill of the `mcp-server-dev` plugin directs, is to go through the widget's own server by invoking one of its other tools. The widget passes the tool's name and arguments to a method on the ext-apps `App` object:

```js
app.callServerTool({name, arguments})
```